Trimming a launch checklist for a brewery-tour booking agent, a developer marks "upload CA certificate" as something to do after the demo. He already has the connection token and figures that is enough to reach the internal booking tools.

That step cannot wait. With MCP tunnels, the Claude Platform research preview for reaching MCP servers in a private network, Anthropic verifies inner TLS to the developer's proxy against the CA certificates registered on the tunnel. While none is active, the tunnel cannot accept connections, and it is also left out of the agent MCP server picker, so the demo agent could not even select it.

In the manual flow, an organization admin opens the tunnel's detail page in the Claude Console and clicks **Add certificate** in the **Certificates** section. With programmatic access, the tunnel stack generates the CA and registers its public certificate automatically.